**Does a plugin's served version only change when an admin picks one?**

*I assumed every switch was a manual admin choice, but our Compliance API feed shows changes nobody remembers making.*

An administrator's choice is only one of the causes. The Compliance API logs `claude_plugin_served_version_updated` when a plugin's served version is updated, and that covers three situations: an administrator or the plugin's owner chose a version, a saved or synchronized version became the served one, or an accepted library submission was published into the plugin.

Check the activity's `trigger` field for the cause. Its possible values are `library_publish`, `manual`, `marketplace_sync`, `save` and `unspecified`. To list just these events:

```
GET /v1/compliance/activities?activity_types[]=claude_plugin_served_version_updated
```